**Code review: posting to Slack from a Claude Managed Agents session**

The change under review lets an agent in a cloud sandbox post Slack messages. It went through three rounds.

**Round one.** The author placed the Slack secret in the agent's system prompt. The reviewer rejected this because API keys in a system prompt, or in user messages, persist in the session's event history. Neither place is an acceptable workaround for credential storage.

**Round two.** The author moved to a vault, the credential store that Anthropic manages, and tried to save a Slack incoming-webhook URL as an `environment_variable` credential. The reviewer explained that this cannot work. The sandbox sees a placeholder for such a credential, and substitution of the real value covers request headers and body only. A webhook URL carries its secret in the URL path, which is never substituted, so path-secret endpoints cannot be vaulted.

**Round three.** The author stored a bot token as the credential and had the agent call `chat.postMessage` with the token in the `Authorization` header. The reviewer approved, noting that vaulted credentials never enter the sandbox. Anthropic-side proxies inject them once the request is outside, so agent-written code cannot read the token, even under prompt injection, unless a service returns it.

The reviewer added two conditions. First, the credential should allow only trusted hosts, because responses arrive in the sandbox unredacted and an endpoint that echoes request headers would hand the token back. Second, if the team moves to a self-hosted sandbox, this design must change: `environment_variable` credentials are not yet supported there, and a custom tool run by the team's own application would take over the call.